**Letting an auditor inspect settings without editing them**

A finance auditor reviewing a Claude Enterprise organization needs to see how Billing is configured but should not alter anything. The same holds for compliance reviewers and security teams looking at other admin areas. A custom role can show such members every page and setting that a manager of the area would see, with all controls disabled or read-only. To arrange this, open the role's Permissions tab and set the relevant area to "Can view."